Step 3, Management Research, of the company research workflow in the initiating-coverage skill (Anthropic's anthropics/financial-services repository) covers 3-4 key executives. The CEO and CFO are always required, and two additional C-suite leaders, such as the COO or CTO, are added. Each executive is researched by finding their LinkedIn profile, reviewing the DEF 14A proxy statement for background, searching for press interviews and noting their tenure at the company.